**Q: Five of us use Claude Code on the same repo. Where should the CLAUDE.md live so we all get the same setup?**

Check it into the repository root. Anthropic's article "How to scale agentic coding across your engineering organization" recommends a project-level CLAUDE.md file there, so that everyone working on the project inherits the same configuration and context automatically. A CLAUDE.md file documents repository conventions, environment setup and project-specific behaviors for Claude Code, Anthropic's agentic coding tool. The article says the value of these files grows when they are shared systematically across teams, and a file committed at the root is how one project's five developers share theirs.